A developer's nightly job looks up the company bucket that Anthropic writes inference data to. One night the lookup fails with HTTP status 400, and his log records only the status number, which tells him little.

The job calls the Claude API's beta Get External Storage endpoint, `GET /v1/organizations/external_storage/{external_storage_id}`, where an External Storage is a bucket in the organization's own cloud account. This endpoint has a specific error code, `invalid_storage_arn`, which comes with HTTP status 400. The code appears in the response body as the value of `error.details.error_code`, so that is the field he should read and log.

The endpoint can also return the Claude API's general HTTP errors, like any other method. His handler should therefore check `error.details.error_code` for `invalid_storage_arn` and still deal with failures that do not carry that code.